**Q: We have `WorktreeCreate` hooks on our Linux servers. I assumed Claude Desktop ignored them for SSH sessions. Still true?**

That assumption is out of date. In its third-party (3P) changes, Claude Desktop v18.57950.1 (2026-12-08) added support for `WorktreeCreate` hooks on Linux SSH hosts. With Worktree on, a new session works in the hook's folder.

The support is on for Bedrock, Vertex AI, Foundry and most gateways without the Admin Console, so check the hooks on your hosts if your deployment is one of those. To turn it off, add `EnterWorktree` to `disabledBuiltinTools`.